Every time Claude edits his puzzle game, Ravi rebuilds it, clicks through the menus by hand, and types back a description of what he saw. He would prefer that Claude check the result on its own.

That is what happens in the iOS Simulator pane of Claude Code Desktop, a public beta on macOS. When Ravi asks Claude to run or test the game, Claude installs it on a simulated iPhone or iPad, taps through it, and reads the screen to verify its own changes. Ravi watches all of this live next to the conversation. One prompt may interrupt the first run: the first time Claude uses a given simulator device, the desktop app might ask him to allow it.